Leaving a restricted runner pool is guarded just like joining one. If a channel or workspace already runs on such a pool, a Claude Tag API request that would take it off is refused, and so is a request whose `settings.environment_id` names a restricted pool. Both changes belong to an organization owner, who makes them in claude.ai. The Claude Tag API, a beta for Claude Enterprise organizations only, reports either refusal as status `400` with `runner_pool_restricted`.